**Giving one group a surface while another goes without**

An administrator in Claude Enterprise may want one group to have Claude Cowork and another not to. The surface, meaning a place where members use Claude, first has to be on for the whole organization. From there, the administrator attaches it to the role applied to the first group, which delivers it to all of that group's Custom-role members, and omits it from the second group's role, so the second group gains no access. Attaching a surface to a group's role in this way is called the role grant.